**Surely Claude can just skim my recent files to find the right document when it runs a Small Business plugin skill?**

It is told not to. The second tenant-scope rule in Anthropic's Small Business plugin is "Search by name, never browse." Every query to a document store, such as Google Drive, M365, Notion or Dropbox, has to carry the business name, the program or project name, or the exact file name that the owner gave. "Recent files" and unscoped folder listings are never a discovery path under this rule. It is one of four rules in `small-business/shared/tenant-scope.md`, which treat a connected document store as not the owner's by default.